**Flattening a chain of links in a Skill**

If the information Claude needs is two hops from an Agent Skill's main file, as in `SKILL.md` → `advanced.md` → `details.md`, the chain is too deep. The fix is to give every reference file its own link in `SKILL.md`, which ensures that Claude reads the complete file when a task requires it. A well-formed Skill lists its files side by side:

```markdown
**Advanced features**: See [advanced.md](advanced.md)
**API reference**: See [reference.md](reference.md)
**Examples**: See [examples.md](examples.md)
```

The guideline behind this layout is to keep references one level deep from `SKILL.md`.